**Bucket is clearly broken, but the Console status never changed. Bug?**

*Our customer-owned bucket for Enterprise Frontier Safeguards stopped working, yet the Claude Console still shows Active with the same check time as before. Shouldn't it have flipped?*

This can happen without a bug. Anthropic checks in-use and **Draining** buckets once a day for Enterprise Frontier Safeguards (EFS, in beta), and that check doesn't always reach a verdict. When it's inconclusive, neither the status nor the last-checked time changes, even if the bucket has stopped working. What you're reading may therefore be left over from an earlier check. An unchanged **Active** label tells you that a workspace is set to use the bucket, and it doesn't confirm that the bucket works today.